**What IRR does Carta Healthcare get with Claude?**

Between 98% and 99%. Anthropic's case study on Carta Healthcare says the company achieves Inter-rater Reliability (IRR) scores of 98-99% with Claude, and describes this as the healthcare industry's gold standard for data quality. The scores apply to Carta's clinical data abstraction work, which is the extraction of answers for clinical registries from hospital records such as physician notes, lab results and surgical reports. Both the range and the "gold standard" description are claims made in that case study.